**Q: Precision up, recall down on Claude Sonnet 5 code review. Meaning?**

That pattern points to over-filtering. Precision is the share of reported findings that are real, and recall is the share of real bugs that get reported. When a review prompt asks for restraint, Claude Sonnet 5 might investigate as deeply as before but turn fewer of those investigations into reported findings, especially for lower-severity bugs. Precision then typically rises, while measured recall can fall even though the model's underlying bug-finding ability has improved. To check, see whether the depth of investigation held steady and whether the missing findings cluster at the low-severity end. If so, look for phrases like "be conservative" or "don't nitpick" in your prompt.